# Code review: surfacing a deprecated MCP feature in a Tier 1 TypeScript SDK

Assume a Tier 1 Model Context Protocol (MCP) SDK in TypeScript on Node.js, where Tier 1 comes from the SDK Tiering System in SEP-1730. A specification revision deprecating a feature has just been released as Current. The pull request contains this code, with `legacyFeature` and the angle-bracket values as placeholders:

```ts
/**
 * @deprecated See <deprecation SEP>. Earliest removal: <date>.
 */
export function legacyFeature() {
  process.emitWarning("legacyFeature is deprecated; see <deprecation SEP>.");
  // existing behavior
}
```

**On the JSDoc tag: approved, and required.** SEP-2596 (created 2026-04-17, Final) says a Tier 1 SDK MUST mark the matching API as deprecated in its next release, through the language's native mechanism. TypeScript uses `@deprecated`; the counterparts include `@Deprecated` in Java, `[Obsolete]` in .NET and the `Deprecated:` doc convention in Go. The tag names the deprecation SEP and the earliest removal date, which the policy asks for where the mechanism permits.

**On the suggestion to hide the tag from users of older revisions: declined.** The marker belongs to the SDK API surface and does not depend on the revision a consumer targets. Showing it to people on an earlier revision is a deliberate forward signal.

**On `process.emitWarning`: keep it.** A runtime warning is a SHOULD, one level below the marker. It reaches developers who never open API documentation, and a conformance test can assert that it fires. A Python SDK could use `DeprecationWarning`, and a configurable logger is also acceptable.

**On postponing the change: not advisable.** These obligations are conformance criteria for Tier 1 status, and persistent failure to surface a Deprecated feature exposes the SDK to SEP-1730's Tier Relegation Process.